Scholar Gateway (Beta) is a connector for Claude that searches current literature from Wiley journals and research databases. Its answers are evidence-backed, drawn from that search rather than from general AI knowledge. One limit applies: the Beta provides access to Wiley content only. Additional publisher sources have been announced as coming later, so articles from other publishers are not part of what the Beta searches.